**Decision guide: where should a Claude Code session in the desktop app run?**

Every session in the Code tab of the Claude desktop app runs in an environment, picked with the environment selector under the prompt box. The selector offers Local, Cloud, and SSH, plus WSL on Windows. Match the choice to your situation.

**The project is a folder on this computer.** Choose Local and open the project's directory.

**You want the work to carry on after you quit the app.** Choose Cloud. A cloud session continues even if the desktop app is closed.

**The work belongs on another machine.** Choose SSH, which connects to a remote machine such as your own server, a cloud VM, or a dev container. The connection has to be added before you can use it. The first time you connect, Desktop installs Claude Code on the remote machine automatically, so there is nothing to preinstall by hand. A task that is already running can keep going while Desktop is disconnected. That comes with a caveat: with a Claude account, the task can stop when its sign-in expires.

**You use Windows and want the session to run on Linux.** Choose WSL. The session runs inside a WSL 2 distribution, and Claude Code, its tools, and git all execute on the Linux side with native paths.

Cloud and SSH both allow work to proceed while you are away from the app. Pick SSH when a specific machine that you can connect to has to do the work, keeping the sign-in expiry in mind, and pick Cloud when you need a session that outlasts the app being closed.